**Q: A coworker on a Mac fixed localhost access in Claude Code with `allowLocalBinding`. I'm on WSL2. Same fix for me?**

No, `sandbox.network.allowLocalBinding` is the macOS fix. On Linux and WSL2, each command that runs in Claude Code's Bash sandbox gets its own localhost, separate from your computer's. A server listening on your machine's localhost therefore isn't the one that the sandboxed command sees.

Add a pattern for the command that must reach the server to the `sandbox.excludedCommands` list. Commands that match can run outside the sandbox, where they have the same access to files and hosts that you do, so write a narrow pattern for that command.